Keeping Claude Code's context small in a large codebase has two parts. First, shut out what is irrelevant: `Read` deny rules stop Claude from opening chosen paths, and `claudeMdExcludes` stops chosen CLAUDE.md files from loading. Second, avoid reading through everything that is left just to find where a symbol is defined. That second job belongs to a code intelligence plugin, which uses a language server for the lookup, so it pairs well with the two exclusion settings.